A solo maintainer of a hobby web app would rather not have his error tracker call a server each time something breaks, and checking for new errors once an hour suits him fine. By default, the Sentry autofix quickstart in anthropics/claude-quickstarts runs a long-lived Node server that receives signed `issue` / `created` webhooks at `/webhooks/sentry` and starts a Claude Managed Agents session per issue. One of its suggested extensions replaces the webhooks with a schedule: a scheduled deployment that runs `search_issues` each hour to find new unresolved Sentry issues. For the details, the quickstart's CLAUDE.md points to the scheduled deployments material in `/claude-api`, which loads the Managed Agents API reference in Claude Code. The schedule is offered only after the basic fix loop works.